**Upgrade notes: from Claude Fable 5.1 to Claude Fable 5.2 with the MCP connector**

Two assumptions that held for a Claude Fable 5.1 agent should be rechecked when its model becomes Claude Fable 5.2. Both concern preserved thinking, under which a replayed `thinking` block is accepted only if the conversation before it has not been edited.

**A shifting MCP tool list now matters.** Suppose an issue-tracker MCP server, reached through the MCP connector, gains a tool between request 7 and request 8. For Claude Fable 5.1 and Claude Opus 5.5 thinking blocks, that difference is not an edit. For Claude Fable 5.2 blocks, it is. An integration that ran cleanly on the first two models has therefore shown nothing about the third. Test it on the new model, or pin the MCP server's tool list where pinning is supported. The MCP connector documentation covers this under "Pin an MCP server's tool list". The advice to test or pin applies to every model with preserved thinking, including those that a changing list does not affect.

**Compaction depends on the model and platform together.** On-demand compaction (beta `compact-2026-09-04`) has an append-only form in which thinking in the kept turns remains valid. On Amazon Bedrock, that form is not listed for Claude Fable 5.2, and the same holds for Claude Mythos 5.2 and Claude Mythos 5.1. A model that the documentation omits for a platform should be treated as lacking the form there.

**If the beta is out of reach.** Without `compact-2026-09-04`, background and keep-tail compaction have no append-only form. The remaining approach is to measure and decide, and to freeze and replay.